**Checking my understanding: in Claude for Financial Advisors, if the concentration read happens to surface a fund flag, it gets placed with the other fund-health flags and not in the concentration write-up. Right?**

Yes. The plugin's fund-health rules say that fund-health content, the health flags and fund ideas a connected platform returns about a portfolio's holdings, goes where the running skill puts it, whichever read returned it. A skill is one of the plugin's workflows.

A flag that comes back from a further read, such as concentration and flagged issues, is sent to the same place as a flag from the platform's fund-health read. It does not go into that further read's own write-up. The skill decides the location, and the read that produced the flag does not change it.